An Admin API script on Claude Platform may go out with an API key even though you exported an `org:admin` access token. The cause is precedence: given both credentials in the environment, the `ant` CLI and the Anthropic SDK choose the key. To have the token sent, first clear `ANTHROPIC_API_KEY`, and keep the token in `ANTHROPIC_AUTH_TOKEN`.